Yesterday a developer for a community theater's volunteer help desk ran `php quickstart.php` and saw Claude's answer print in the terminal. Her request through the Anthropic PHP SDK held one user message:

```php
$message = $client->messages->create(
    model: Model::CLAUDE_OPUS_5_6,
    maxTokens: 1000,
    messages: [
        ['role' => 'user', 'content' => 'What does an usher do?'],
    ],
);
```

The real help desk has to handle follow-up questions, follow standing instructions about tone, and notice why a reply ended. She wonders what to study next.

These needs map onto the core patterns of the Claude Messages API: multi-turn conversations for the back-and-forth, system prompts for the standing instructions, and stop reasons for why a response finished. Every Claude integration uses Messages API patterns such as these, so they come right after a successful first call. The guide titled "Using the Messages API" teaches them. Comparing models and browsing further features can follow once those basics feel comfortable.